**Q: We use `reuse` in Claude Approvals to keep approvals across pushes. Could someone get approved and then slip in an edit to `REVIEW.md`?**

Yes, an approval can still count after a push adds a change to a protected file, which is a file that controls how pull requests are reviewed. To stop that, add a rule for those files to your root `.claude/approvals.yml`, and omit the `reuse` key from that rule only:

```yaml
# in .claude/approvals.yml, under rules
  - purpose: "Earlier approvals stop counting when a push adds a change to these files."
    paths: ["**/.claude/**", "REVIEW.md", "**/CODEOWNERS", "**/.gitmodules", "**/.gitattributes"]
    nested: inherit
    verdict: { claude: comments, seats: 1 }
```

`nested: inherit` keeps the rule in force under policy files in subdirectories. The rule works once the policy that contains it is enforced. If you have an organization policy, put the rule there instead, with `org:` patterns.